When a user changes any control, the visual result should re-render right away, without a press of an "Apply" button, since no such button is allowed. That instant response to each adjustment is mandatory for all playgrounds, which are single-file HTML explorers with controls and a preview. Anthropic sets it out under the name "Live preview" in the `playground` skill of the claude-plugins-official repository.